Borderless mode renders an MCP App's inline content edge-to-edge in Claude, with no padding from the host. That makes honoring `safeAreaInsets`, the pixel values in `hostContext` that mark the safe area, essential. Bordered mode is more forgiving, since the card's built-in padding absorbs most of the insets. The mode is chosen with `_meta.ui.prefersBorder`, and when that's unset, content is borderless on web and bordered on mobile.